An interactive page is one of the output forms of Claude Tag, the product for working with Claude in workspace channels and threads. Anyone who has access to the channel can open the page. To revise it, a person replies with the change they want, and Claude updates the page at the same link.